Before a week full of client reviews, a junior advisor spends his evenings pulling together the same kinds of Flourish information for each appointment. He asks a senior colleague whether hooking the firm's Flourish data up to Claude would help with that sort of repeated work.

His colleague points to Flourish Financial, a listing in the Claude marketplace for the Flourish MCP Server, which gives advisors access to Flourish client data from within Claude. The listing states: "By connecting Flourish with Claude, you can accelerate routine analysis, streamline client meeting prep, and support recurring tasks." The second of those three uses matches his evening preparation, and the third covers work that comes around again and again. These benefits are the listing's claims, and it attaches no figure for time saved.